Acceptance of forced tool use (`tool_choice` type `tool` or `any`, which makes Claude call a tool) extends to every Claude model outside this group: Fable 5.2 and 5.1, Mythos 5.2 and 5.1, Opus 5.6 and 5.5, and Sonnet 5.6 and 5.5. Claude Opus 5 (`claude-opus-5`) is among the models that accept it. On them, the thinking mode matters. Adaptive thinking is compatible, whereas manual extended thinking, set with `thinking: {type: "enabled"}`, makes the Claude API return an error.